**Q: Built a three-column table in a Notion page through the API. Can I widen it to four later by patching the block?**

No. The Notion API reference in the notion-api skill of Anthropic's claude-tag-plugins repository says `table_width` cannot be changed after creation, so choose it when you create the table. A `table` block takes `{table_width, has_column_header, has_row_header}`, and its children are `table_row` blocks. Each row has the payload `{cells: [[rich_text...], ...]}`, with one inner array of rich-text objects per column, and the length of `cells` must equal `table_width`. A row for a table whose `table_width` is 3 holds three inner arrays:

```json
{"type": "table_row", "table_row": {"cells": [[{"text": {"content": "A"}}], [{"text": {"content": "B"}}], [{"text": {"content": "C"}}]]}}
```